Older integrations sometimes control thinking manually with a `budget_tokens` value. That approach is known as extended thinking and comes from earlier Claude models. A developer bringing such an integration to Claude Sonnet 5 will find another mode in the model's specifications: the model determines the amount of thinking, guided by the `effort` parameter. Claude Platform calls this mode adaptive thinking.